**Briefing: coverage and access terms of Aptus.AI - NextOS**

*Subject.* Aptus.AI - NextOS is a Claude marketplace plugin that connects an AI assistant to the Aptus.AI legal platform. Today its function is NextOS's legal research.

*Legislation and regulation.* The plugin's listing describes coverage at different depths. Italian law and EU law are covered in depth. Luxembourg is also covered in depth, with the qualification that this depth is for financial-market regulation. Beyond these, the listing claims legislation and regulatory sources from other jurisdictions, and it names France, the UK, the US, San Marino, Hong Kong and Singapore among them.

*Case law.* Court rulings come from a narrower set of places than legislation does. The case law available is that of Italy and of the Court of Justice of the EU.

*Full source list.* Aptus.AI publishes the complete list of sources at https://aptus.ai/en/enterprise/our-technology/#sources.

*Access.* Using the plugin requires an Aptus.AI account, and that account must have an active subscription.

*Behaviour toward the account and the texts.* The plugin is read-only. It changes nothing in the user's account, and it never returns the full text of a source.

*Tools.* Three tools are provided:

- `find_legal_sources`
- `get_court_ruling`
- `get_legal_source_provisions`